`betas` is the only optional argument of the `anthropic_beta_tunnel_certificate` data source in the Anthropic Terraform provider. Its type is List of String, and each entry is a value to send in the `anthropic-beta` header. These values are additions. The data source always sends `mcp-tunnels-2026-06-22`, and the provider's own `betas` are sent as well, so the data source's `betas` extends that set and does not replace it.